An analyst at an investment fund is sizing up companies that sell AI to injury lawyers. For one startup he needs two things: how much real casework has passed through its software, and which parts it builds itself. Anthropic's case study of EvenUp answers both. It reports that firms using the EvenUp platform had resolved more than 200,000 cases and secured more than $10 billion in damages for injury victims. The work is split in two layers. Claude models handle the reading, extraction and reasoning. On top of that, EvenUp adds personal injury (PI) data, domain expertise and proactive automated workflows. The analyst can therefore credit the language work to Claude and the PI-specific layer to EvenUp, noting that the case and dollar totals are the case study's figures.